Linking an organization to your Verification Portal profile later, after the Enterprise Frontier Safeguards (EFS) beta terms were accepted on Claude Platform on AWS, can still bring activity recording to it. A parent relationship works differently: recording doesn't pass from a Claude Console organization up to its parent organization or across to the parent's other organizations. The feature doing the recording is the Compliance API, and customers can't switch it off themselves in a Claude Console organization with EFS.